A progress update is a note that Claude writes between tool calls. When Claude Sonnet 5.5 runs on the Claude API with thinking off through the setting below, at `high` effort or lower, each such note reaches the client as a `thinking` block holding summary text.

```json
"thinking": {"type": "between_tools"}
```

The block type can mislead: under this setting the model does not think before responding, so these blocks hold no up-front reasoning. They go back to the API unchanged, together with everything else in that turn.